After a participant misses a required clinic visit, the study site tries to make contact and reschedule, explains why keeping to the assigned visit schedule matters, and finds out whether the person wants to continue and/or should continue. Lost-to-follow-up status applies once a number of scheduled visits, filled in by the protocol author, have been missed and site staff cannot reach the person. This wording is customizable example text from Section 7.3 of `FDA-Clinical-Protocol-Template.md`, an asset of the clinical-trial-protocol skill in the anthropics/healthcare repository.